**Who remembers the cart in a stateful MCP server**

A shopping cart built on the Model Context Protocol (MCP, version 2026-07-28) splits the work in two, following non-normative design guidance. The server holds the contents and retrieves them by key on every call, while the language model passes that key from one `tools/call` to the next. The key first arrives in the result of `{ "name": "create_basket", "arguments": {} }`:

```json
{
  "content": [{ "type": "text", "text": "Created basket bsk_a1b2c3" }],
  "structuredContent": { "basket_id": "bsk_a1b2c3" }
}
```

The model then reuses it (required `_meta` request metadata is left out here for brevity):

```json
{
  "name": "add_item",
  "arguments": { "basket_id": "bsk_a1b2c3", "sku": "..." }
}
```

That shared key is the handle `basket_id`.